Linear MCP is a Model Context Protocol server that the claude-automation-recommender skill, in the Claude Code Setup plugin, recommends for teams tracking issues in Linear. The skill treats issue references shaped like `ABC-123` as a sign of a Linear workspace. It also suggests the server for sprint planning, with backlog management as the example, and for creating issues from code, such as auto-creating issues for TODOs.